A manufacturing systems developer is reading through a defect-investigation workflow and wants to know which supporting file governs each stage, starting with the rules on mismatched clocks.

In the `root-cause-capa` skill of Anthropic's Claude for Manufacturing plugin, four files in the `reference/` folder load at set points. `reference/time-alignment.md` loads at Step 1, always, because the skill calls that its highest-risk step. `reference/pattern-checks.md` loads at Step 2 and covers the four computed checks and how to report them: statistical process control (SPC) drift, clustering, maintenance correlation and recurrence.

At Steps 3 to 5 the skill loads `reference/8d-and-candidates.md`, which covers causal chains, ranking and the eight disciplines of the 8D report. `reference/redaction.md` loads at Step 7, where the customer-facing pack is produced, and covers what comes out, what must stay, and the redaction diff.